**Once I approve a scenario in the 55ip connector, it places the trades, correct?**

No. The 55ip MCP behind the J.P. Morgan Asset Management (55ip) connector for Claude does not execute anything. Its marketplace listing says, "The 55ip MCP generates proposals only; it does not create transactions." The output is a Tax Transition Proposal, a personalized proposal that illustrates scenarios for moving a client's holdings into a new investment strategy. Advisors use that proposal to explore a transition before taking action, evaluating alternatives before they decide how to proceed. The connector capability is limited to existing 55ip clients.